Two Slack members can each send Claude a direct message and be served through different access. For the member with a connected Claude account, the one-to-one conversation runs under their personal claude.ai account. For the member with no connected Claude account, the message reaches the admin-placed sets of access called bundles. This split by account connection is how Claude Tag treats one-to-one DMs.